**Q: I'm new to Claude Managed Agents and would like my agent to fan a big task out to lots of other agents. Which setting switches that on?**

The feature you want is dynamic workflows, in beta on the Claude Platform as of October 9, 2026. It lets the agent write a program that sends many agents out in phases and merges their results. You enable it by setting the agent's `multiagent` field to this value:

```json
{"type": "multiagent_20261001", "workflows": {"type": "enabled"}}
```

The outer `type` is `multiagent_20261001`, and the nested `workflows` object has its own `type` set to `enabled`. The beta sits under the `managed-agents-2026-04-01` header. You then tell the agent in its system prompt when to start a run.